# Decision guide: steering an agent around its sandbox on Amazon Bedrock

Create Session (`POST /anthropic/v1/sessions`), a beta endpoint of Claude Managed Agents on Amazon Bedrock, has several settings that concern locations in the sandbox, the place where a session's built-in tools run. Three of them belong to a `sandbox_path` resource, an entry in `resources` that names a folder or file the sandbox already holds.

| Your goal | Setting | Where it goes | Limit or default |
|---|---|---|---|
| Choose where built-in tools start | `working_directory` | Top level of the body | Default `/mnt/workspace` |
| Tell the model where finished work belongs | `is_output` | `sandbox_path` resource | Default false |
| Say what a path holds | `description` | `sandbox_path` resource | 1024 characters |
| Say how to use a path | `instructions` | `sandbox_path` resource | 4096 characters |

**Starting point or destination?** The `working_directory` is an absolute path of up to 1024 printable ASCII characters with no ".." segment. Omitting it, sending null and sending an empty string all give `/mnt/workspace`. The flag `is_output` does a different job: when it is true, the model is told to put finished work at that resource's path. Null means false.

**Contents or procedure?** Both `description` and `instructions` are optional and reach the model as context. A statement such as "sales exports by month" fits `description`. A direction such as "start with the newest export" fits `instructions`, which has the larger limit.

**Now or later?** Make the resource decisions before sending the request, because the resources of a session's sandbox cannot be changed once the session has been created.

```json
{
  "working_directory": "/mnt/workspace/project",
  "resources": [
    {"type": "sandbox_path", "path": "/mnt/workspace/out", "is_output": true}
  ]
}
```